Anyone in a channel running Anthropic's On-Call Kit can ask "safe to merge?" or a similar status question, and Claude answers from `ONCALL.md`'s health signals and the open incident records. Teams that also want standing status must opt in. They then get a report written each cycle to a single linkable page, with channel posts limited to event gates. Changes are measured against the most recent post the channel really received, not against an unseen report. This optional reporting is the `weather` skill and its routine.